Four messages into a circuit-board review, an electronics design tool has used Claude Fable 5.1 twice, Claude Opus 5.5 once, and now Claude Fable 5.1 again. The engineer wonders which reasoning was available on the last two turns.

Preserved thinking settles it, provided that the tool sends one complete, unedited history with all thinking blocks, which hold Claude's reasoning from each turn. On turn three, Claude Opus 5.5 can't read the two Claude Fable 5.1 blocks. The API drops them for that request without an error, and Claude Opus 5.5 answers without that reasoning while adding a block of its own.

On turn four, Claude Fable 5.1 reads all three earlier blocks: its own two and the one from Claude Opus 5.5. This works because the API never changes your messages and a dropped block doesn't count as a change to the conversation, so both models' blocks stay valid.